**I keep seeing "EFS" mentioned in connection with Claude Platform. What is it, and is it generally available yet?**

EFS stands for Enterprise Frontier Safeguards. It is Zero Data Retention (ZDR) for eligible organizations that use Claude's most capable models, such as Claude Fable 5.2. Anthropic doesn't retain your prompts and responses. Instead, Sealed Safety Data (prompts, responses, and model reasoning, encrypted in Anthropic's format) is written to storage that your organization owns.

As for status, EFS is in beta. It is offered under your agreement with Anthropic, for example the Internal use only terms, the Commercial Terms of Service, and the Service Specific Terms.